**Going from "Disconnected" to "Connected" in the MCP Inspector**

A status of "Disconnected" in version 2 of the MCP Inspector means that the inspector is not connected to the Model Context Protocol (MCP) server under test. The inspector is the Python MCP SDK's browser tool for debugging servers. Getting the status to read "Connected" is the opening step of a testing session, and it is done by turning on the switch on the server's card, which starts the server.